**Q: Is there a way to get accessibility guidance written into my repo so my coding agent follows it, using the Axe plugin?**

Deque's Axe Accessibility plugin, listed in the Claude marketplace, has a skill for that called mcp-generate-instructions. According to its description, it should be used when you ask to "generate accessibility instructions", "add axe instructions to my repo" or "bake a11y into my coding agent", where a11y means accessibility. It is one of the plugin's four skills. Requests to scan and fix a page belong to a different one, mcp-audit, and requests to configure the Axe MCP Server belong to mcp-setup.